**Q: How do I hand credentials to a plugin's MCP server? One of mine is an HTTP API, the other a local Python process.**

The plugin-dev mcp-integration skill for Claude Code shows a pattern for each. For the HTTP server, put a static or environment-variable token in `headers`, and document the required environment variables in the README:

```json
{
  "type": "http",
  "url": "https://api.example.com",
  "headers": {
    "Authorization": "Bearer ${API_TOKEN}"
  }
}
```

The local process is a stdio server, and it receives configuration and credentials through the `env` object:

```json
{
  "command": "python",
  "args": ["-m", "my_mcp_server"],
  "env": {
    "DATABASE_URL": "${DB_URL}",
    "API_KEY": "${API_KEY}",
    "LOG_LEVEL": "info"
  }
}
```

Values such as `${DB_URL}` are substituted from the user's shell environment.